Priya's Zoom Contact Center integration stopped working an hour before a demo, and she has no idea which layer to blame. Stepping through code could take all afternoon, so she wants a quick pass over the usual suspects first.

The Contact Center 5-Minute Preflight Runbook is written for that moment. It is the file `skills/contact-center/RUNBOOK.md` in the partner-built Zoom plugin for Claude, in Anthropic's knowledge-work-plugins repository on GitHub. It is meant to be used before deep debugging, and it catches the most common Zoom Contact Center integration failures quickly, covering integration path, credentials, lifecycle order, context switching, cleanup and SDK versions.

The runbook describes itself as an operational convention: recommended, but not a required skill file. The entrypoint of the skill is `SKILL.md`, so Priya treats the runbook as a checklist that sits beside it.